**Q: All our docs are in Notion. I assumed the claude-code-setup plugin only recommends Notion MCP for searching them. Is that the whole use?**

No, search is one of three uses. The claude-automation-recommender skill in that plugin lists Notion MCP as best for a Notion workspace used for documentation. (MCP stands for Model Context Protocol, and an MCP server connects Claude to an external tool or service.) According to the skill's reference file, `mcp-servers.md`, a team that keeps its docs in Notion can use the server to read and update pages. For a knowledge base, the example is searching documentation, which is the use you had in mind. Meeting notes are the third case, with creating summaries as the example. Updating pages and creating summaries both go beyond lookup.